Built for RAG (Retrieval-Augmented Generation), the `search_result` content block is how Claude Platform lets a developer's own text become citable. The developer wraps each retrieved piece of content in a block of this type and turns citations on. A supported model such as claude-opus-5 then cites it in the same manner that it cites web search results. The feature is called search results, and its intended use is any RAG application whose answers need attribution to the developer's documents.